Zero data retention (ZDR) does not cover the Claude Files API; the feature is marked as not eligible. Its retention rule is that a file stays in storage until one of two things happens: it is explicitly deleted, or it reaches its configured expiration. Deletion is one of the file management operations that the Files API offers.